The cloud provider's audit log reflects a customer-managed encryption key (CMEK) in use on Claude Platform. Attaching the key to a workspace in the Claude Console produces the message **Workspace settings updated.** From the point at which the key takes effect, Anthropic's calls to it are visible in that log, for example the calls to a key held in AWS KMS.